# Which Claude Code setting controls which part of model choice?

Full control over the model that Claude Code users run on comes from combining several settings, each with one job. Start from the outcome you want.

| Goal | Setting |
| - | - |
| Limit the named models users can switch to | `availableModels` |
| Apply that allowlist to the Default option in `/model` | `enforceAvailableModels` |
| Block versions that an allowlist entry would otherwise permit | `deniedModels`, `availableModelsMatch` |
| Pick the model a session starts on | `model` |
| Fix what an alias such as `sonnet` resolves to | The `ANTHROPIC_DEFAULT_*_MODEL` variables |

**Is the account's default a model you want to restrict?** Then `availableModels` is insufficient by itself. Under the default prefix matching, Default can remain on the account's runtime default. Add `enforceAvailableModels` in managed settings, or block that model.

**Do you care about families or about versions?** For families, `enforceAvailableModels` with your allowlist is enough. To also pin the version behind a permitted alias, add an `env` block that sets a variable such as `ANTHROPIC_DEFAULT_SONNET_MODEL`.

**Should new releases arrive automatically?** By default they do: the entry `claude-opus-5` also admits later releases that extend it, such as Opus 5.5, as soon as Claude Code supports them. To hold one back, name it in `deniedModels`, or set `availableModelsMatch` to `"exact"`, which makes every model ID in `availableModels` admit only the version it names. An `"exact"` list influences the Default option only if the managed `availableModels` list names at least one model or family. Both keys work only in managed settings and need Claude Code v2.1.283 or later.